**The `Hub` class in the Claude Cookbook latency multi-agent recipe**

`Hub` holds the shared, in-memory state of one team run in the Python Claude Cookbook recipe "Multi-agent teams under latency pressure and budgets". It keeps an inbox and an `asyncio.Event` per agent, each agent's status, per-agent task-tool call counts in `usage`, and the run's `log`. Its `new_helper_name` method registers helpers as `helper1`, `helper2` and so on.

```python
class Hub:
    def __init__(self):
        self.inbox: dict[str, list[dict]] = defaultdict(list)
        self.event: dict[str, asyncio.Event] = defaultdict(asyncio.Event)
        self.status: dict[str, str] = {}
        self.usage: dict[str, Counter] = defaultdict(Counter)
        self.log: list[dict] = []
        self._ids = itertools.count(1)
```